**Entry-level `defer_loading` is invalid on two toolsets**

`defer_loading`, the Claude API setting that delays a tool until tool search discovers it, has a special location for computer use and browser use. On `computer_toolset_20260801` and `browser_toolset_20260801`, it is set for each member tool inside the entry's `configs` object. Placing it on the toolset entry itself causes the request to be rejected. The value must also resolve identically on every enabled member. Tool search runs on Claude 4.5 and later models.